A 70/30 split governs the window whenever participant gallery elements exist: the upper 70% shows the active speaker, and the lower 30% holds the gallery, each tile as wide as the total width divided by the number of gallery elements. An empty gallery gives the active speaker the entire window. This is the layout of the "Custom UI Video Rendering" example for the Zoom Meeting SDK on Windows, in the partner-built Zoom plugin from Anthropic's knowledge-work-plugins repository, computed in `LayoutVideoElements()`:

```cpp
int activeHeight = (int)(totalHeight * 0.7);
int elemWidth = totalWidth / (int)galleryElements.size();
```